Raising `max_tokens` on a bulk job that Claude is already working through is not possible in place, and neither is adding or removing a request. The Message Batches API does not allow a submitted batch to be modified. The route to a corrected job has two steps: cancel the existing batch, then submit a new batch holding the fixed requests. Expect a possible delay before the cancel takes hold. The canceled batch might also hold partial results for requests processed before the cancellation.